**Discard, resend, compare, escalate**

When structured output from the Claude API doesn't fit its schema, the first move is to throw the response away: its tool calls stay unexecuted and it never joins the history. Your code then submits the request again, aware that server tools might repeat work they already did. Should that attempt also fail, compare the keys and values requested by the prompt with those in the schema. If no difference turns up, the request goes to a log or a person rather than being dropped. This sequence is the recovery for `schema_enforcement_failed`, a stop reason on models later than Claude 5.5.